**ISO 8601 time formats in the Zoom REST API**

The Zoom REST API writes times in ISO 8601 and uses two variants, according to the API Architecture guide in the rest-api skill of the partner-built Zoom plugin (anthropics/knowledge-work-plugins). The pattern `yyyy-MM-ddTHH:mm:ssZ`, ending in Z, is UTC time, as in `2025-03-15T10:00:00Z`. The pattern `yyyy-MM-ddTHH:mm:ss`, with no Z, is local time and is read together with the `timezone` field, as in `2025-03-15T10:00:00`. Some Report APIs accept only the UTC form, so the guide says to always check the endpoint reference for the accepted format.